**Worked Example: Investigating a Change in Threads Performance**

Suppose a marketing team notices that its Threads account performed differently this month and wants to know why. The team has added Threads Insights - Automations.app, a Claude marketplace plugin from Automations.app. According to its listing, the plugin supplies Threads analytics skills for post and account insights, follower growth, audience breakdowns, link attribution, content testing, and organic performance reporting. One possible sequence uses three of its skills, which are the plugin's named, task-specific parts.

**First, the overall review.** "Why did performance change?" is one of the two questions that `threads-account-audit` is described as handling; the other is what is working. The skill reviews organic analytics for an authorized Threads account, so the team applies it to its own authorized account.

**Second, discovery.** The team next wonders where people came across its posts. The `threads-discovery-sources` skill explains where users discovered Threads content, under one condition: native Insights, meaning the analytics view in Threads itself, has to show a source breakdown. The team checks for that breakdown before relying on this step.

**Third, the kind of response.** Imagine that likes rose during the month. Likes and views can be passive, so the team asks whether real discussion took place. That is the job of `threads-conversation-quality`, which assesses whether Threads produced meaningful conversation as opposed to passive views or likes.

Across these steps the team has looked at the account overall, at where content was found, and at the conversation it generated.